**Moving a registered bucket from pending to available in the Claude API**

A bucket registered as External Storage in the Claude API begins as `pending_configuration`, and activating it gets it verified and made available. That step is a `POST` to `/v1/organizations/external_storage/{external_storage_id}/activate`. The call does not re-verify storage that has left the pending state: if the storage is available, active or draining already, no check runs and it is returned as it was. In the beta reference the operation is named Activate External Storage.